**Q: We just moved our bakery and changed our opening times. Could Windsor.ai for Social Media fix that on Google, or is it only for posts?**

It can handle both updates. On Google Business Profile, the Windsor.ai for Social Media connector from the Claude marketplace updates address and hours, along with details, categories, services, service areas, attributes and open status. Posts are covered too: it can publish, edit or delete them. The connector also replies to reviews and adds or removes photos, so pictures of the old shop could be removed and new ones added. Its listing says that Claude asks you to confirm each change before it runs.